Elicitation is the option that Anthropic's `build-mcp-app` skill says to check before building a widget for an MCP server. The skill describes it as spec-native, needing zero UI code and working in any compliant host, and says to use it whenever it covers the need. It handles yes/no confirmations, picking from a short enum, and filling a flat form with fields such as name, email and date. For those three cases the skill rates a widget as overkill.